**Q: I remember newer tool features needing `client.beta.messages`. Do I have to migrate my calls there before using `input_examples`?**

No migration is needed. `input_examples`, the array of sample inputs that shows Claude how to call a tool, is a plain field on a normal `tools` entry in the Claude API. It needs neither a beta header nor the beta namespace, so an ordinary `client.messages.create(...)` request can include it.

The limit to watch is the kind of tool. Examples work on user-defined tools and on Anthropic-defined client tools. They do not work on server tools, and the computer use and browser use toolsets don't support them either, so leave the field off those entries.